The List SMS logs API in Zoom Contact Center appears under two classic OAuth scopes in the Zoom plugin's `classic-scopes.md` reference (anthropics/knowledge-work-plugins). Viewing all contact center SMS log information corresponds to `contact_center_sms:read:admin`, whereas viewing a sub account's SMS log information corresponds to `contact_center_sms:master`. The `:master` ending marks sub account access for voice calls too: reading a sub account's voice call information with List voice call logs is tied to `contact_center_voice_call:master`.